**What shell scripts ship with the claude-cookbooks Kubernetes example for hosting the Claude Agent SDK, and what is each for?**

Three scripts sit at the top level of the `kubernetes/` directory:

- `kind-quickstart.sh` runs the example locally, end to end, on kind. It installs Calico because kind's default CNI (kindnet) doesn't enforce NetworkPolicy.
- `teardown.sh` deletes the kind cluster and removes `certs/`.
- `generate-certs.sh` creates a self-signed CA and a proxy certificate for the egress proxy, which terminates TLS from the agent pods and re-encrypts requests to Anthropic's API.

When you deploy to your own cluster instead of kind, the README's steps still call `./generate-certs.sh`, right after you build and push the agent, gateway and egress-proxy images.